A conversation with an agent in Claude Managed Agents alternates between waiting and working. While the agent awaits input, the session shows `idle`. Receiving a new event switches it to `running`, and it drops back to `idle` once the work is done. Two more values complete the set of four: `rescheduling`, which leads into `running`, and `terminated`, where a session ends. Together they form the session lifecycle, `rescheduling -> running <-> idle -> terminated`.